Anselm maintains a shared backend for a chain of climbing gyms, and it calls several Claude models. He would like one reasoning setting copied across all of them, or simply to leave the setting out everywhere.

Neither shortcut is safe to assume. In the Claude Messages API, `ThinkingConfigParam` is the configuration for Claude's thinking, and it takes one of four forms:

```
ThinkingConfigParam = ThinkingConfigEnabled or ThinkingConfigDisabled or ThinkingConfigBetweenTools or ThinkingConfigAdaptive
```

Which `type` values are accepted depends on the model, and so does what happens when `thinking` is omitted from a request. A form that one model accepts is not guaranteed for another. Anselm checks Anthropic's thinking documentation for each model's behavior and stores the `thinking` configuration per model instead of once for the whole backend.